A library's book-recommendation kiosk needs to tell Claude, partway through a chat, that the children's section filter was just switched on. The deployment's model and platform combination does not support mid-conversation system messages, the `role: "system"` entries that the Claude API lets apps append to `messages[]` where support exists.

The fallback is a `<system-reminder>` block: the operator instruction written as text inside the user turn.

```json
"messages": [
  ...history,
  {"role": "user", "content": [
    {"type": "text", "text": "<system-reminder>Recommend children's books only.</system-reminder>"},
    {"type": "text", "text": "Anything good about dragons?"}
  ]}
]
```

For prompt caching it has the same profile as a `role: "system"` message, since it sits after the history. The trade-off is trust. Text in user content can be forged by anything that writes to user-visible input, so a visitor could type a matching block. The `role: "system"` message is the non-spoofable channel wherever it is supported.